A teaching assistant cloned Anthropic's courses repository from GitHub to prepare a workshop on testing prompts. She opened the folder for the fifth lesson and wanted to know what had to be in place before anything would run, and what to type.

That lesson is "Promptfoo for evals: an introduction", lesson 5 of Anthropic's prompt evaluations course, and it lives in `prompt_evaluations/05_prompt_foo_code_graded_animals` in the anthropics/courses repository. Its README gives two steps in order. The first is to set the `ANTHROPIC_API_KEY` environment variable, which fits a course about running evaluations with the Anthropic API. The second is to start the evaluation:

```
promptfoo eval
```

For her workshop handout she wrote the steps in that sequence: set `ANTHROPIC_API_KEY`, and only then run `promptfoo eval`.